An application that streams from the Claude API may one day receive an event type it has not seen before, even though it never changed versions. That is allowed: new variants of enum-like output values can appear inside one version. So can extra output values, new optional inputs, and altered conditions for particular error types. Keeping the same `anthropic-version` header value preserves existing input and output parameters, but it does not prevent these four changes.